A bookkeeper using claude.ai notices browser entries that seem to come from other companies. He assumes that anything from an outside firm is advertising and that he can decline it.

Several outside cookies on Anthropic websites serve security and are classed as Necessary cookies, which provide basic functionality and cannot be refused. Stripe sets `__stripe_mid` on .anthropic.com and .claude.ai for 1 year. Cloudflare sets `__cf_bm`, lasting 30 minutes, and `cf_clearance`, lasting 1 year, on .anthropic.com, claude.ai and .console.anthropic.com. Google sets various functionality and security cookies on .google.com, with various lifespans.

So a third-party origin does not tell him the category. The advertising-related group is Anthropic's Marketing cookies, which are not necessary to deliver the Services. He can control how his personal data is shared or used at "Settings > Help > Your privacy choices" in the overflow menu of claude.ai.